Lucía marked the final tool in her inventory agent so that Claude would reuse its work. She expected her long system instructions to be covered as well, since in her Python file they are defined above the tools, but they keep getting reprocessed.

The position in her file has no bearing on Claude prompt caching. Behind the scenes, tools, system prompt and messages are joined in that specific order when fed into Claude. A cache breakpoint (`"cache_control": {"type": "ephemeral"}`) covers everything up to where it sits in that sequence. On the last tool, it caches everything up to that tool, but not the system prompt or the messages. To include her instructions, Lucía puts a breakpoint on the system prompt's text block, which comes after the tools and therefore covers both.